**Reference table: what you need before using five Claude Platform capabilities**

Some capabilities depend on an approval, some on the type of organization, and some on a role. The table lists the entry conditions as they were announced in December 2026.

| Capability | Announced | Condition | Status |
|---|---|---|---|
| Offering Enterprise Frontier Safeguards (EFS) to your own customers | December 17 | Approved company, eligible customers | Beta |
| Usage and cost by tag in the Usage and Cost Analytics API | December 16 | Eligible Claude Enterprise organization | Beta |
| Creating an app for signing in with Claude | December 16 | No access request | Beta |
| API tracing on Claude Models on Google Cloud (Anthropic managed) | December 15 | `roles/claude.admin` role | Announced as available |
| Plugins API | December 14 | Claude Enterprise organization | Out of beta |

Four rows need more detail.

The tag breakdown grouped usage and cost by a tag such as a cost code. It spanned projects together with the chats and sessions outside them.

The sign-in app was created in the Claude Console. The absence of an access request did not remove review: a developer tested the app with up to 10 test users and then published it for review.

For tracing on Google Cloud, the holder of the role adds an OpenTelemetry destination in the Claude Console or with the Admin API, and the API exports spans for the requests to that destination.

With the Plugins API, an organization could list the plugins it has, publish new versions from its own pipelines, and control who can use each plugin.